**Q: We deliver our Claude Desktop Vertex settings from a bootstrap server, and some values don't take effect until the user approves them. Is that a bug?**

No, that is the default for keys labeled "consent required". In Claude Desktop on 3P (third-party inference) with Google Cloud's Agent Platform, formerly Vertex AI, the label covers these keys, among others:

- `inferenceVertexBaseUrl`
- `inferenceVertexOAuthClientId`
- `inferenceVertexWorkforceAudience`
- `inferenceVertexWorkforceUserProject`
- `inferenceVertexWorkforceOidc`

A value that a bootstrap server delivers for one of them applies only after the user approves it, unless machine-scoped device management set that server's address. The `trustBootstrapDelivery` key overrides that default. The same value needs no approval when you set it in an MDM profile, the local configuration file or the Enterprise Admin Console.